**Incident review (hypothetical): the shell we thought we had removed, Claude Managed Agents (beta)**

**Summary.** An engineer updated the `report-writer` agent to disable `bash`. A day later, `bash` calls still appeared in three places. The platform behaved as designed in each.

**Place 1: scheduled work.** A deployment pins an agent version, and ours still pointed at the old one. *Fix:* we pointed every deployment at the new version.

**Place 2: a lead agent.** The `coordinator` agent names `report-writer` in the `predefined_agents` (java, php: `predefinedAgents`; csharp, go: `PredefinedAgents`) list of its `subagents`, and it kept the version it had pinned. A listing under `workflows` works the same way. *Fix:* we updated `coordinator` as well.

**Place 3: sessions already open.** An agent update reaches only new sessions.

- For a session running `report-writer` directly, we waited until it was `idle` and updated that session's tools.
- For a multiagent session led by `coordinator`, the session update did not remove `bash` from `report-writer`. Such an update passes new `allowed_domains` and `blocked_domains` lists, set on the web tools of the agent the session runs, to every other agent from that agent's next turn. The other agents' enabled tools and permission policies stay as they were. We updated each agent and started a new session.

**A second defect.** The engineer's first update sent only the built-in toolset entry, which dropped a custom tool. An agent update replaces the whole `tools` (csharp, go: `Tools`) array, and so does a session tools update.

**Follow-ups.**
1. Build every update from the complete list of entries to keep.
2. After any tightening, check deployments, agents that list the changed agent, and existing sessions.